# Questions and answers: toolbars, pop-up lists, and comments in Claude Docs

**Are the formatting toolbar and the doc's toolbar the same thing?**
No. Claude Docs has both. You reach the formatting toolbar by selecting text and pressing Cmd+F6 (Ctrl+F6 on Windows). The doc's toolbar sits above the text, and Escape from the text usually lands there, on the doc tabs button at its start. Doc tabs are the tabs within a doc.

**Do they share keys?**
Mostly. Both use the Left arrow and Right arrow to move between buttons, and Home and End for the first and last. Return (Enter on Windows) uses a button in either. The formatting toolbar also accepts Space, opens a button's drop-down with the Down arrow, and returns to the text with Escape or Tab.

**What does Tab do in the lists that appear as I type?**
It chooses the item, just as Return does. That holds for the insert menu (/), the mention list (@), and the emoji list (:). Typing more filters the list, the Down arrow and Up arrow move through it, and Escape dismisses it.

**How do I read a comment without losing my place?**
With the cursor in the commented text and nothing selected, press Cmd+Option+M (Ctrl+Alt+M on Windows). Focus moves to the comment, and Escape restores the cursor's position. Pressing the shortcut again from the text opens the next comment on the same words.

**Does that work on every keyboard?**
It fails on some Windows layouts, including German, Russian, and Greek. There, Ctrl+Alt+M comments on selected text but doesn't open the comment at the cursor, so use the comments beside the text.